A tidy-minded developer on an invoice categorizer closes everything he opens. For one kind of request he makes a temporary variant of his Claude client with an added timer, and he is about to write a cleanup step that closes the variant afterward.

He should leave that step out. In the Anthropic Python SDK, `client.with_middleware()` adds middleware (a function that runs around the HTTP send) by returning a copy of the client. That copy shares the original client's HTTP client, so don't close the copy.

```python
timed = client.with_middleware(timing_middleware)

message = timed.messages.create(
    model="claude-opus-5-6",
    max_tokens=1024,
    messages=[{"role": "user", "content": "Categorize: printer paper, 3 boxes"}],
)
# No cleanup of `timed`: its HTTP client is shared with `client`.
```

In this snippet, `timing_middleware` is his own middleware function and `client` is his existing `Anthropic` instance, which the rest of the application keeps using.